`srt-proxy`, the standalone HTTP proxy from Anthropic's Sandbox Runtime, has a known limitation in how it passes request bodies to the decider, the external process that allows or denies requests. A `body` frame is not chunked, so a single frame carries the entire body. That can reach the largest `max` of 32 MiB, which is about 43 MiB as base64. Until the decider has read it, the proxy holds both the body and its frame, and this is why the bodies held at once are bounded.